An AI coding agent working with Twilio needs to know which APIs to call, the order in which to call them, and which things to steer clear of. Procedural knowledge of this kind is what Twilio Skills provide, as the Claude marketplace listing describes them. They are included in the Twilio plugin for Claude Code.